cold-start-interview is a skill in AI Governance Legal, a plugin in the Claude marketplace. It runs an interview that learns the user's AI governance practice, and it writes this file:

```
~/.claude/plugins/config/claude-for-legal/ai-governance-legal/CLAUDE.md
```

The material it draws on for that file includes the user's AI policy and a reference impact assessment.